**What exactly ends up in the cache on the second step of a tool loop?**

*Claude API with thinking on. My breakpoint (`cache_control`) sits on the tool result. I assumed the entry holds the whole exchange, reply included.*

Prompt caching stores a request's content, not the response it produces. Consider this second request, where `cache=True` marks the breakpoint:

```text
User: ["What's the weather in Paris?"],
Assistant: [thinking_block_1] + [tool_use block 1],
User: [tool_result_1, cache=True]
Response: [thinking_block_2] + [text block 2]
```

Four things are cached: the user message, `thinking_block_1`, `tool_use block 1` and `tool_result_1`. The new response, `thinking_block_2` and `text block 2`, is not in that entry. The earlier thinking block is included even though thinking blocks cannot be marked with `cache_control` themselves.